`voyage-4-nano` differs from the other latest-generation Voyage AI text embedding models in how you get it. You download its open weights from Hugging Face, under the Apache 2.0 license, and run the model yourself; the Atlas Embedding and Reranking API does not serve it. Its default embedding dimension also stands apart: 2048, where `voyage-4` and its other siblings default to 1024. Dimensions of 256, 512, and 1024 remain options, and the context length is 32,000 tokens.